Dana administers Slack for a logistics company that used the earlier Claude in Slack before pairing its workspace with Claude Tag, which is Claude working in Slack channels with its own accounts in a team's tools. One operations lead misses the old behavior and asks her to put his channel back on the previous bot.

She can't. That earlier version, labeled Legacy in the Claude Tag admin console, has stopped answering in the channels of a paired workspace, and an admin can no longer move a scope (the organization-wide Slack root, a workspace or a channel) onto Legacy.

Direct messages split in two. One-to-one DMs carry on unaffected. Group DMs get no answer from Claude Tag while the workspace is still set to Legacy. Organizations that never ran the earlier Claude in Slack can ignore Legacy entirely.